Agent Skills act as additions to models, so how well a Skill works depends on the Claude model underneath it. A Skill should be tested with all the models it is planned to run with. Instructions that work perfectly for a Claude Opus model might need more detail for a Claude Haiku model. When one Skill is meant for several models, the aim is a set of instructions that works well with every one of them.